**`get_proportions()` on a trained DestVI model**

`spatial_model.get_proportions()` returns the cell type proportions at each spot from a trained DestVI model. The scvi-tools skill in Anthropic's bio-research plugin writes one column per cell type into `adata_spatial.obs`, named with the prefix `prop_`, and plots the first six with squidpy's `sq.pl.spatial_scatter` in three columns.

```python
proportions = spatial_model.get_proportions()

for ct in adata_sc.obs['cell_type'].unique():
    adata_spatial.obs[f'prop_{ct}'] = proportions[ct]

sq.pl.spatial_scatter(
    adata_spatial,
    color=[f'prop_{ct}' for ct in adata_sc.obs['cell_type'].unique()[:6]],
    ncols=3
)
```